**Anthropic account team and support for HIPAA questions**

The Anthropic account team handles a Claude Enterprise organization's questions about its Business Associate Agreement (BAA), the Implementation Guide for HIPAA Entities, and the unified HIPAA configuration. An organization without an account team contacts Anthropic's support team instead. A support request must not include protected health information (PHI).